Coding agents were being adopted by nearly all organizations surveyed for the 2026 State of AI Agents Report, and similarly quantitative tasks such as financial planning and supply chain optimization came next. The report links this to usage data showing that computer and mathematical tasks made up 44% of Claude's API traffic, a share measured in Anthropic's 2025 Economic Index.